**If sending fails in the email-agent demo's bug-forwarding action, does the handler throw? I figured I'd need to catch that myself.**

The handler catches it. In the email-agent demo (anthropics/claude-agent-sdk-demos), the TypeScript handler of `forward_bugs_to_engineering` wraps the email lookup, AI analysis, sending, labeling and notification in one try/catch. When any of those steps throws, it logs the error through `context.log` with "error" as the second argument, then returns a failed `ActionResult` whose message includes `error.message`:

```typescript
} catch (error) {
  context.log(`Failed to forward bug report: ${error}`, "error");
  return {
    success: false,
    message: `Failed to forward bug report: ${error.message}`
  };
}
```

Check `success` on the returned object to detect the failure, and read `message` for the reason.